The per-session skill limit in Claude Managed Agents (beta) is 500. Skills are filesystem-based resources of domain expertise, and they are attached at the time an agent is created. The limit is measured over the deduplicated set of skills across every agent in the session, so a skill that several agents share adds one to the count.